**Design note: dropping hand-built headers from a C# provisioning service**

*Background.* A C# service provisions customer-owned storage on Google Cloud Storage for Enterprise Frontier Safeguards (EFS, in beta). It grew out of a cURL prototype and still assembles the prototype's headers for each Admin API request:

```text
anthropic-version: 2026-10-21
anthropic-beta: efs-2026-10-01
authorization: Bearer $ANTHROPIC_AUTH_TOKEN
```

That set is right for raw HTTP, where all three headers go on every request and the bearer value is an access token with the `org:admin` scope. The service now calls the Anthropic C# SDK, so most of this code is redundant.

*Decision 1: remove the version and credential headers.* The SDK sends both. The `ant` CLI, which operators use for manual checks, does too. The service only has to run with the token in `ANTHROPIC_AUTH_TOKEN` and with `ANTHROPIC_API_KEY` unset.

*Decision 2: keep the beta value for two operations.* External Storage requests, which act on Anthropic's record of the bucket, get the beta header from the SDK. Attach and detach are workspace requests that set `inference_data_privacy`, and there the service passes `efs-2026-10-01` to the SDK.

*Decision 3: log the error text whole.* A refused request makes the C# SDK call fail with an error whose text holds the full response body. On-call engineers look in it for `error.details.error_code`. The Python, TypeScript, Go, Java, PHP and Ruby SDKs report refusals the same way, and the `ant` CLI prints the whole body. Rust is the exception: its error text lacks the body, and the code comes from calling `error_code()` on the API error.